**Worked example: budgeting Canva calls for an eight-row campaign**

This example uses the figures in the gotchas file of the social-content-engine skill, part of Anthropic's small-business plugin.

**The limits.** The file states that Canva caps API usage at 100 requests per minute per token, and that one design costs about 5 calls, covering autofill, export and polling. Totals grow quickly: 10 rows at 4 candidates each come to 40 designs and roughly 200 calls, and the math gets worse with parallelism.

**The unbudgeted run.** In the file's bad example, the calendar is approved and 4 candidates for each of 8 rows are fired in parallel at once. About 160 API calls go out in 90 seconds, `RATE_LIMIT_EXCEEDED` appears on post 5, retries loop and the owner is blocked.

**The budgeted run.** At Step 4 the skill has Claude show the arithmetic and ask for a decision before generating. Eight rows at the default of 3 candidates give 24 designs, and 24 designs at about 5 calls each give about 120 calls:

```
Step 4: "8 Canva rows × 3 candidates = 24 designs, ~120 API calls.
Proceed at default 3 candidates per row?"
```

**The pacing.** At Step 6 Claude is to work row by row. The 3 candidates for row 1 go out in parallel, a 30-second pause follows, then row 2, another pause, and so on. The gotchas file puts this at about 12 designs per minute and describes it as well under the quota.

**If the quota is reached anyway.** Claude is instructed to stop instead of retrying in a loop, show the owner what has been completed, and offer three choices: drop to single candidates, pause for an hour, or move to captions with the designs already done.